A developer at a legal-research service has a Python script that compares client firms with Anthropic's eligibility list for zero data retention (ZDR). It writes matches to a local file, and the remaining step is to register each match with Anthropic.

The Anthropic Python SDK does this through the beta user profiles update method, which marks one end customer as eligible:

```python
client = anthropic.Anthropic()

profile = client.beta.user_profiles.update(
    "uprof_011CZkZCu8hGbp5mYRQgUmz9",
    policy_attestations={
        "efs_edc_20261119": {
            "type": "list",
            "eligibility_list_id": "elst_011CZkZEw1jJdr7oATSiWoB2",
        },
    },
    betas=["platform-efs-attestation-2026-11-05"],
)

print(profile.policy_attestations)
```

Both IDs are samples. The `uprof_` value becomes the firm's own user profile ID, and the `elst_` value becomes the ID of the list version the script matched against. The `betas` argument has to be passed by hand on this call. Printing `policy_attestations` on the returned profile shows the mark that was set.